**Unpausing a deployment blocks the next plan**

Resuming a paused Claude API deployment changes no file in your repository, yet the following sync is refused. Toggling the pause state in either direction is treated as an outside edit, and so is the automatic pause that follows a failed run. First verify that no one altered anything else, because the override replaces those alterations too. If the deployment is currently paused, the override won't resume it. The override is the `--force` flag of `ant apply`, the `ant` CLI command (1.30.0 and later) that manages resources from files.